A meeting-notes app on macOS 27 sometimes sends transcripts that are too long. Its developer currently guesses at size by dividing the character total by a constant, and wants an exact measurement from Claude before sending.

Token counting is the relevant capability, but Claude for Foundation Models doesn't provide it. The beta Swift package, which serves Claude through Apple's Foundation Models framework, is limited to what Apple's provider protocol can express, and token counting is not part of that.

The app can handle the failure after sending instead. A request over the API's size limit (HTTP 413), or an invalid request whose message contains the word `context`, surfaces as `LanguageModelError.contextSizeExceeded`. The usual prompt-too-long error arrives differently, as an error type that the package doesn't make public, so the app also needs a general `catch` that reads `localizedDescription` for the API's message.